The enforce-voice command of Tribe AI's Brand Voice plugin for Claude Cowork has a fallback for the case where brand guidelines turn up neither in the session nor in the user's working folder. Claude is told to ask the user to supply them in one of three ways: by running one of these two commands, or by pasting the guidelines directly into the conversation.

```
/brand-voice:discover-brand
/brand-voice:generate-guidelines
```